**512-dimension Voyage AI embedding, binary output, `len()` says 64. Did I lose dimensions?**

All 512 are there. With `output_dtype="binary"` or `output_dtype="ubinary"`, available on Voyage AI models that support those types, each dimension is reduced to one bit, and every eight bits are packed into one 8-bit integer. The returned list is therefore 1/8 of the real dimension: 512 / 8 = 64.

How a packed byte is written depends on which option you chose. `ubinary` gives the byte as is, as a `uint8`. `binary` gives an `int8` computed with the offset binary method, which means 128 is subtracted from the unsigned value. A byte worth 77 unsigned appears as -51 in `binary` output. To read the bits from a `binary` integer, add 128 back first.